# Checklist: handling duplicates and removing an import in Claude Desktop on 3P

Use this list when you added the same sessions folder twice in the **Import from Claude** wizard of Claude Desktop on third-party (3P) and now see repeated items.

**Identify the cause**

* Check your app version. Before 3.1623.0, adding a folder again copies every session a second time.
* On 3.1623.0 and later, sessions marked as already imported are skipped and the others are copied.
* Look for sessions that changed after the first import. Each one is copied again as a separate session.
* Look for numbered project names. A name such as **Northwind (1)** means the project arrived a second time.

**Know what removal deletes**

* **Remove** can't be undone.
* The sessions that the import brought are deleted, and so is anything you added to them since.
* Projects that the import made can be deleted too, along with the designs and slide decks that it brought.
* In Claude Desktop 20.24353.0 or later, a deleted project takes its memory notes with it.
* In those same versions, a project survives if you started a chat, a task, or a Code session in it.
* On versions earlier than 20.24353.0, delete any project notes that you want gone before you remove the import, since the app stops showing them afterward.

**Remove the import**

1. Go to **Settings > Import & export**.
2. Find the import under **Import history**, and confirm that it is the one holding the copies you don't need.
3. Click **Remove** next to it.